Before committing to a roadmap, the tech lead at a theatre ticketing startup wants to flag which planned Claude Enterprise automations rest on pre-release features.

He can sort the plan by Enterprise Admin API key scope, the permission that each automation needs. Four groups of scopes cover APIs that are in beta:

- Admin API project tags: `read:project_tags`, `write:project_tags`
- Admin API IP allowlist: `read:ip_allowlist`, `write:ip_allowlist`
- Connectors API: `read:connectors`, `write:connector_requests`
- Claude Code Managed Settings API: `read:claude_code_managed_settings`, `write:claude_code_managed_settings`

Two individual abilities are in beta as well. Signing members out everywhere falls under `write:members`, and reading user preferences falls under `read:compliance_user_data`, which works only while the Compliance API is on. A script that ends a box-office temp's sessions therefore gets a beta flag on his roadmap, as does anything that tags projects.